**When an MCP SDK issue cannot be reproduced from what it contains**

A report filed against a Model Context Protocol (MCP) SDK may leave out the details that a maintainer would need to recreate the problem. Under the triage labeling that the MCP SDK tier rules require, such an issue gets a status saying that there is too little information to reproduce it. Status names are fixed and shared by all MCP SDK repositories, with one chosen per issue, and the name for this situation is `needs repro`.